**Got the error below. Would `between_tools` get around it?**

```text
"thinking.type.disabled" is not supported for this model. Use "thinking.type.adaptive" and to minimize thinking, set "output_config.effort" to "low".
```

No. This 400 `invalid_request_error` from the Claude API says that the model you called always thinks. Send `"between_tools"` to such a model and you get the same message back, with `between_tools` named in it.

You have two ways forward. Stay on the model, leave out `thinking`, and lower effort, for example with `"output_config": {"effort": "low"}`. Or switch to a model that can turn off thinking, such as Claude Opus 5 or Claude Haiku 5.5 with `disabled`, or Claude Sonnet 5.5 with `between_tools`, each at `high` effort or lower.